**Our agent loop only cares about Claude's conclusions, yet responses arrive stuffed with raw page text from fetches that Claude's code already processed. Can the API leave that out?**

It can. Set `response_inclusion` to `"excluded"` on the web fetch tool, using `web_fetch_20260318` or later:

```json
{
  "tools": [
    {
      "type": "web_fetch_20260318",
      "name": "web_fetch",
      "response_inclusion": "excluded"
    }
  ]
}
```

When a completed code execution call in the same response consumed a fetch, the Claude API then removes that nested pair altogether: both the `server_tool_use` block that requested the fetch and its result block. The option is meant for agentic workflows like yours that have no use for the raw page content. Without it, the default `"full"` returns those pairs.